**Q: Self-hosted Claude Managed Agents on Docker Compose. How do I get down to just Postgres running before loading a backup?**

A: There are four steps, all in the terminal you prepared for the restore. First run `unset CMA_SANDBOX_WORKSPACE_KEEP`, since a value in your terminal can turn idle cleanup back on. Next, run `docker compose down` in the Compose directory where you last started the stack; after a failed redeploy, that's the old release's directory. Then go to the old Compose directory and stay there for the rest of the restore. Finally, start only the database:

```bash
docker compose up -d --wait postgres
```